Missing tools on an agent that saved normally are the symptom of a private address in self-hosted Claude Managed Agents. Check where the Model Context Protocol (MCP) server's hostname resolves. When every address is private, the server won't connect by default, because it reaches an allowed hostname only at a public address. The hostname's presence in `mcp.allowed_hostnames` lets the agent be saved but doesn't lift that restriction.